The launch-watcher agent in the product-legal plugin of Anthropic's claude-for-legal repository sets its model and tools in the front matter of its definition file:

```
model: sonnet
tools: ["Read", "Write", "mcp__jira__*", "mcp__linear__*", "mcp__*__slack_send_message"]
```

Besides `Read` and `Write`, the list covers Jira tools, Linear tools and a Slack send-message tool. The file's description names three trigger phrases, "what launches are coming", "what should I know about" and "launch radar", and it adds that the agent can also be run on a schedule.